**`client.beta.organization.workspaces.create()`**

`workspaces.create()` is the Admin API call that adds a workspace, a partition for API keys, spend limits, rate limits, and usage reporting, to a Claude Console organization. In the Anthropic Python SDK (`anthropic>=1.1.0`, with an admin credential) you pass a `name` and can attach `tags`. Tags hold metadata of your own choosing, such as a cost center, and they are returned on every read of the workspace.

```python
TEAM = "research-20260826-180659"
workspace = client.beta.organization.workspaces.create(
    name=TEAM,
    tags={"team": "research", "cost-center": "4711"},
)
print(workspace.id, workspace.name, workspace.tags)
```